Farid administers a small server and has been asked to keep four Claude Code processes idling so that new sessions begin quickly. He has to decide how much RAM to set aside for processes that aren't doing any work yet.

The developers start these with `prewarm()`, the alpha function in TypeScript Agent SDK v0.3.282 or later. It launches a spare, which is a Claude Code process that waits until `claim()` binds it to a session. Each spare uses roughly 230 to 260 MB of memory while it waits.

Four spares therefore come to roughly 920 to 1,040 MB. The figure describes the waiting period before a claim. Farid also asks the team how many different option sets they run, since settings such as `mcpServers` and `hooks` are fixed at `prewarm()` and each distinct set needs a spare of its own.